Masjidbox is a plugin listed in the Claude marketplace for looking up a masjid, which is a mosque. It finds a masjid either by name or by searching near a place. Once the masjid is found, the plugin can read four kinds of information about it: its prayer times, its jumu'ah times, its details, and the donation campaign it runs. The plugin is read-only, and using it does not require an account.